Two figures summarise how much hydrophobic surface a designed binder shows: the total exposed hydrophobic area and the area of its largest patch. Getting them starts with deleting the target from the complex model and running freesasa on what remains to obtain solvent-accessible area per atom. Exposed side-chain atoms from A, V, I, L, M, F, W, Y, P, plus C where present, form a patch when connected within roughly 5 Å. The definition belongs to the developability reference of the Binder Gauntlet skill in Anthropic's anthropics/life-sciences repository.